**`claude plugin validate`**

`claude plugin validate` is a shell command that checks what Claude Code reads from a mod's files. Pass it the directory that holds the mod:

```bash
claude plugin validate ./first-mod
```

The command catches two kinds of problem: a bad manifest, and a module that Claude Code can't read. It runs without starting a Claude Code session, which makes it a first check when a mod seems to do nothing.